# Example: an activity log for a multiagent session

An operator wants one line per event showing who is working and who said what in a Claude Managed Agents session (beta, header `managed-agents-2026-04-01`). The primary thread, which is the stream at `/v1/sessions/{session_id}/events/stream`, condenses the activity of all session threads and supplies what the log needs. This Python function formats one event from it:

```python
def log_line(event):
    match event.type:
        case "session.thread_created":
            return f"new: {event.agent_name} ({event.session_thread_id})"
        case "session.thread_status_running":
            return "a thread started activity"
        case "session.thread_status_idle":
            return f"awaiting input: {event.stop_reason}"
        case "session.thread_status_terminated":
            return "a thread terminated"
        case "agent.thread_message_sent":
            return f"to {event.to_agent_name}: {event.content}"
        case "agent.thread_message_received":
            return f"from {event.from_agent_name}: {event.content}"
```

The first four cases follow a thread's lifecycle, and the `stop_reason` on the idle event explains why the agent stopped.

The last two cases cover messages. On this stream a sent event is the primary agent giving a subagent a task or follow-up, with the target in `to_session_thread_id`. A received event is a subagent's report or question, with its origin in `from_session_thread_id`.

No separate branch is needed for advisor consultations. They emit these same events, and the reserved name `anthropic.advisor` shows up as `agent_name` on lifecycle events and as `from_agent_name` on the delivered advice.

The "terminated" line should be worded neutrally, not as a failure. It means only that the thread takes no further input. Causes include archiving and an unrecoverable error, and every advisor thread terminates when its consultation ends.